**The lifetime check at Anthropic's token-exchange endpoint**

Anthropic's token-exchange endpoint accepts identity tokens from workloads that use Workload Identity Federation to reach the Claude API. One of its checks concerns lifetime: a token whose lifetime exceeds the maximum configured for its federation issuer is rejected. That maximum is 1 hour by default. The check covers JWT-SVIDs (signed SPIFFE identity tokens) from every SPIFFE implementation, so SPIRE and other SPIFFE-conformant issuers face the same limit.